Mei manages developer relations, and several teammates have been asking to get the company's plugins publicly listed. She tracks these requests through chat messages and keeps losing the thread.

Such a request is a plugin directory submission: a request to list a plugin in the public plugin directory. The Claude API's compliance activity feed (`GET /v1/compliance/activities`) records submissions on the API platform under three activity types:

- `platform_plugin_directory_submission_created`
- `platform_plugin_directory_submission_updated`
- `platform_plugin_directory_submission_deleted`

All three carry a `submission_id`, such as "psub_01HX...". Mei can filter the feed with the `activity_types[]` query parameter and group the results by `submission_id` to see when each submission was created, changed or deleted.